**Tracing a session: who runs each tool call, and where the result goes**

Consider an agent in Claude Managed Agents (beta) on `claude-opus-5-6` that is asked to repair a failing build and then file a ticket. It has the built-in toolset plus one custom tool, defined by the developer, for the ticket system. The sequence below is one possible session.

**Step 1, run the build.** The built-in `bash` tool runs bash commands in a shell session. This build prints 180,000 characters.

**Step 2, handle the long output.** That amount passes the limit of 100,000 characters (about 25,000 tokens), so the platform saves the output to a file in the sandbox without being asked. What reaches the model is a truncated preview and the file's path. The `read` tool reads files from the sandbox filesystem, so the full log is still within reach.

**Step 3, change the code.** A misspelled setting calls for `edit`, which replaces a string in a file. A missing configuration file calls for `write`, which puts a file on the sandbox filesystem.

**Step 4, file the ticket.** Execution moves to the developer's side here. The application runs the custom tool separately and returns its result, which the agent uses to carry on. Had the ticket tools lived on an MCP server, the MCP connector would have supplied them instead.

**Variation.** In a session with async tools, the tool calls are issued from scripts, and more than one script can use the shell.